**The `id` field on a newly created Message Batch (Rust)**

The `id` field on the value returned by `batches.create` identifies a batch in the Claude API's Message Batches API. With the Anthropic Rust SDK, record it immediately after creation, since processing can run for as long as 24 hours. Three later calls take it as their argument: `batches.retrieve`, `batches.results` and `batches.cancel`.

```rust
let batches = client.messages().batches();
let mut batch = batches.create(requests).await?;
println!("Created {}", batch.id); // store it: a batch can take up to 24 hours
```

Here `requests` is an array of `BatchCreateRequest` values.